Some households go quiet past their normal rhythm of contact, and a financial advisor may be losing them without noticing. Ranking those silent households, by factors such as how they felt the last time, is the job of a skill that works on the advisor's own book of clients. It is named client-attrition-risk, it belongs to the Zocks Advisor Intelligence plugin in the Claude marketplace, and it needs the Zocks MCP connection in order to run.